If a Claude batch had no refusals, nothing should be resubmitted; if it had some, each needs a rebuilt request. Python SDK code handles both cases with a list. While looping over the results, it appends a dictionary per refused `entry`, reusing the `custom_id` and placing `model`, `max_tokens` and `messages` under `params`. Only a non-empty list reaches `client.messages.batches.create(requests=retries)`.

```python
retries: list[Request] = []

# for each refused entry; prompts holds the original text by custom_id
retries.append(
    {
        "custom_id": entry.custom_id,
        "params": {
            "model": "claude-opus-4-8",
            "max_tokens": 1024,
            "messages": [{"role": "user", "content": prompts[entry.custom_id]}],
        },
    }
)

if retries:
    batch = client.messages.batches.create(requests=retries)
```